# Troubleshooting: empty, null or capped values in Compliance API project details

These entries cover responses from `GET /v1/compliance/apps/projects/{project_id}`, the Claude Compliance API endpoint that describes one project.

**Symptom: `tags` is `{}`, although the project is known to have tags.**
The `tags` field maps the text of each tag key to the text of its value, as in `{"cost_code": "CC-100"}`. The map is empty when tags aren't served for the project, so `{}` is not proof that the project has none. A report built on this field should label such a project "no tags returned" and avoid calling it untagged.

**Symptom: `user` is null, so the creator can't be identified.**
Normally `user` holds the creator's `id`, which is a tagged ID, and `email_address`. A null value has two possible causes. Either the creator's account has been deleted, or the creator is no longer a member of an organization that the key may read. The null itself is the same in both cases.

**Symptom: `chats_count` is above zero for a project that has no chats.**
Check the boolean `is_coordinated`. When it is true, the project's conversations are remote sessions, and `chats_count` counts those.

**Symptom: `chats_count` shows 5,000 and goes no higher.**
The field reports the project's chats or, when `is_coordinated` is true, its remote sessions, counted up to 5,000. Treat a value at that ceiling as possibly lower than the real total.

**Symptom: attachments seem to be missing from `chats_count`.**
That field counts conversations. The number of attachments in the project is a separate field, `attachments_count`.